Remote MCP servers, which companies deploy to give remote access to services and tools through the MCP protocol, call for a trust check before they are used with the Claude API. Users should connect only to servers they trust. They should also review two things for each server before connecting through Anthropic's MCP connector: the server's security practices and the server's terms.